Jonas, a freelancer, is building a command-line assistant for an architecture firm. A separate process already offers the tools, and he is sketching the smallest interface that would let Claude use them. His draft lists a dozen methods, and he suspects that is too many.

For tools, an application needs its Model Context Protocol (MCP) client for two main jobs. The first is getting the list of available tools to send to Claude, for which the client sends the MCP server a `ListToolsRequest`. The second is executing a tool when Claude asks for it, for which the client sends a `CallToolRequest`. The client receives a result for each request. In the Python client from the Claude Academy course "Building with the Claude API", these jobs become two methods on a custom class, `list_tools()` and `call_tool()`, which Jonas's CLI code can call directly.